Before pitching his janitorial supply business to a school district, Curtis wants to know who the district already buys from and what exactly it pays them for. A single yearly total would tell him little; he is after the individual items.

Vendor spend data in Civic IQ addresses this kind of question. Civic IQ is a Claude marketplace listing for companies that sell to US state and local government, and it describes vendor spend as "which vendors agencies pay, and for what, line by line". Curtis would ask in plain language inside Claude, naming the agency and the sort of goods he cares about, and Civic IQ would search its government data. The listing says results link to the source document.

Cost is the catch for Curtis. Vendor spend is part of Civic IQ's paid plans, so the free plan, which needs no credit card, does not include it.